**Questions and answers about Serena for Claude**

**Where is Serena found, and what kind of software is it?**
Serena appears in the Claude plugin marketplace. It is an MCP (Model Context Protocol) server, which means that it adds tools for Claude to use, and those tools perform semantic code analysis. Its listing says it offers intelligent code understanding, refactoring suggestions and navigation of a codebase, all by way of Language Server Protocol integration.

**What does it change about how Claude handles code?**
The listing claims that Serena makes Claude a coding agent with IDE-like capabilities, an IDE being an integrated development environment. It does this by supplying semantic retrieval and editing tools that work at the level of symbols, such as individual classes, functions and methods.

**Does Claude need to read whole files?**
By the listing's account, no. Symbol-level tools are said to let Claude move through large codebases without reading entire files.

**How do the tools become available?**
Claude gains the semantic code tools automatically once Serena is installed.

**What can a user ask for?**
Three kinds of request are described: finding symbol definitions, locating references across the codebase, and making targeted edits. A user might ask Claude to show where the `authenticate` function is defined, to find every reference to the `UserService` class, or to insert a logging statement after the `validateInput` method.